An authorization server that registers Claude only through Dynamic Client Registration (DCR) doesn't meet the prerequisites for connecting an organization's users automatically, since DCR is unsupported there. The accepted options are a Client ID Metadata Document or a client that Anthropic set up for the connector server's URL. This registration rule belongs to Enterprise Managed Auth, called auto-connect in Claude and offered on Team and Enterprise plans.